**What to send after a `thread_not_found` response**

On the Claude Messages API, `thread_not_found` (HTTP 404, in `error.details.error_code`) tells a client that the message thread it tried to continue can't be continued. Message threads are a beta, sent with the header `message-threads-2026-08-12`, that keeps a conversation on the server for a short time. The error gives no reason. The remedy is a replay: take the whole conversation from the application's own copy and send it as a new create request, including `system` and `tools` if the conversation uses them.

```json
"thread": {"type": "create"}
```